A setup guide written by a colleague tells a film post-production studio's developer to click "Rotate", but her screen shows no such button. She is connecting the studio's first approval server to Claude and needs the key for confirming that incoming calls are signed.

In Inference hooks, the Claude Enterprise feature that sends prompts and tool calls to an AI security server for a verdict, that key is the signing secret, managed under **Request signing**. One button has two labels. When the organization has no secret yet, it reads **Generate secret** and creates the first one. Afterward it reads **Rotate secret** and replaces the current secret.

Before any later rotation, she should have a place ready to store the value. The new secret is revealed only once, and the old secret can no longer be retrieved. Configuring Inference hooks requires the Owner or Primary owner role.